The per-entry privilege flag in the `/chronology` skill of Anthropic's litigation-legal plugin (repository anthropics/claude-for-legal) has three states: `priv: ok`, `priv: flag` and `priv: review`. It is applied only when the privilege posture is B-mixed, the option a user picks when documents are mixed or not yet screened for privilege. The governing rule is never to silently decide that a subjective privilege test isn't met. `priv: ok` is reserved for confidently non-privileged material with no plausible privilege theory, such as filings, regulatory correspondence, public documents and counterparty communications without the client's counsel.